Having turned on command sandboxing for her organization, Nadia asks what should happen on a laptop where the sandbox can't be set up. Her answer is that Claude Code shouldn't run there at all until the machine is fixed. The key for this is `failIfUnavailable`, which sits inside the `sandbox` object:

```json
{
  "sandbox": {
    "enabled": true,
    "failIfUnavailable": true
  }
}
```

When `failIfUnavailable` is `true`, Claude Code refuses to start if the sandbox fails its startup check. There is one exception for her to note in the rollout message: the refusal to start doesn't apply in an Anthropic-hosted environment. Nadia adds the key to her organization's `managed-settings.json`, which administrators can also deliver as identical JSON through MDM or server-managed settings.